"Couldn't load Slack scopes. Reload the page to try again.", "Couldn't check this channel just now", and "Something went wrong starting a session" are three Claude Tag errors whose first fix is a retry. The first appears when the **Slack** page or a workspace or channel page fails to load, and it calls for reloading the page. The second arrives in place of a reply in a channel; mention `@Claude` again. For the third, retry first and investigate the session start further only if the error persists.